Dana, the only product lawyer at a growing software company, had ten minutes between meetings and doubted that such a short setup could capture how she actually judges launches. She was installing the Product Counsel Plugin (product-legal) from Anthropic's claude-for-legal repository. Its cold-start-interview skill builds a practice profile, a plain-text configuration file holding the team's risk calibration, review framework and escalation rules.

The skill addresses her doubt at the end. After writing the profile, Claude is told to close with a note headed "Your practice profile learns," which says the profile gets better as the user uses the plugins. The note sets the expectation in two sentences: "Ten minutes of setup gets you a working profile. A month of use gets you one that reads like you wrote it yourself." By that account, Dana's first session yields a usable profile that she refines through use.